Priya, a research librarian, scripts her citation exports into a new folder called `refs`, which sits beside a file named `HEAD`. After Claude ran a command for her, `refs` was missing and a folder with a long unfamiliar suffix had appeared.

Her files are safe. With Bash sandboxing on, Claude Code runs Claude's shell commands in a sandbox, and when such a command ends it can rename a new `objects` or `refs` folder that has contents. The new name follows the pattern `<name>.claude-sandbox-quarantine-<hex>`, and everything inside stays intact. Priya restores the folder this way:

1. She closes the Claude Code sessions in the parent folder.
2. She moves the `HEAD` file out of the parent folder. The same applies if `HEAD` is a symlink.
3. She renames the quarantined folder to its original `<name>`, which here is `refs`.